A pub-trivia league app catches a contestant cheating and severs the tie to his Claude account, meaning it as a ban. By the next quiz night he is back on the leaderboard under the same identity.

That is expected behavior for signing in with Claude, in beta on Claude Platform. Unlinking ends the sign-in connection, the lasting link that let the app get new ID tokens without another sign-in. It doesn't block the user, and it doesn't change his `sub`, the identifier in his ID token claims. Nothing stopped him from signing in again.

The ban has to live in the trivia app. Because the `sub` is the same after an unlink, the app can record that value as blocked and refuse any sign-in that carries it.